Devon, an engineering manager at a travel booking company, has a list of twenty expectations for how Claude Code should work on team machines. Some are preferences and some must hold without exception, and he had planned to write them all as prose in one place.

Claude Code offers two organization-level tools with different jobs. Managed settings provide technical enforcement: the client applies those rules no matter what Claude decides to do. A managed CLAUDE.md, the instruction file deployed for all users on a machine, provides behavioral guidance. It shapes how Claude acts, but it isn't a hard enforcement layer.

Devon should split the list. A command that must never run goes in managed settings under `permissions.deny`. A preference such as code style goes in the managed CLAUDE.md.